To control how long most Claude Cowork scheduled task runs are kept on an Enterprise plan, an organization adjusts its chat retention period or its retention period for all data. Two roles are named as able to do this: Owners and Primary Owners. Anthropic's December 8, 2026 Claude changelog points them to the location of both settings, which is Organization settings > Data and Privacy.